An accountant in Toronto is helping her brother, who lives in Ohio, pick a blender, and she wants to be sure which stores and which currency she is looking at before she quotes him a price. The Shopping by Supraise plugin for Claude covers US retailers, among them Amazon, Walmart, Target and Best Buy, and it shows prices in USD. Every seller price on the product cards Claude displays is therefore a US dollar figure from a US retailer. She can pass those numbers to her brother as they appear, knowing they are not in Canadian dollars.